**Cheat sheet request: name of the "send a turn" method on Claude's message thread helper, per SDK?**

| SDK | Call |
| --- | --- |
| Python | `thread.send({...})` |
| TypeScript | `await thread.send({...})` |
| Java | `thread.send("...")` |
| PHP | `$thread->send([...])` |
| C# | `await thread.Send(...)` |
| Go | `thread.Send(ctx, anthropic.BetaMessageThreadSendParams{...})` |
| Ruby | `thread.send_message({...})` |

Ruby is the one with a different word, and C# and Go capitalize it. Behavior matches in all seven: the helper adds the beta header for message threads, creates the server-side thread on the first turn and continues it afterward. Minimum releases are Python 2.2.0, TypeScript 1.2.0, Java 3.2.0, PHP 1.2.0, C# 13.2.0, Go v2.2.0 and Ruby 2.2.0. Rust has the `thread` parameter but no helper.